The chief scientific officer of a diagnostics company has several teams eager to try AI next week. Nobody has agreed on goals, department heads hold different views, and no one is responsible for oversight. She asks what should come first.

In Anthropic's three-step approach to AI adoption in life sciences, the answer is the opening step, "Lay the foundation." Organizations begin by building a solid base made of three things: strategy, stakeholder alignment, and governance. Those match the three gaps she has noticed.

The order is explicit in Anthropic's Enterprise AI Transformation Guide for Life Sciences. Pilots come next, in the step called "Launch a pilot," and wider rollout comes last, in "Scale impact." Following the approach, which Anthropic says is built for the realities of regulated science, she would work on the base before her teams start their trials.